**Questions from a network team about TLS inspection of an MCP tunnel**

These answers cover an MCP tunnel in Claude Enterprise whose setup component and tunnel client connect to Anthropic through an HTTP forward proxy that intercepts TLS.

**Will inspecting everything let us read MCP requests?**
No. MCP requests and responses are wrapped in a second TLS session that runs between Anthropic and `mcp-proxy`, the tunnel stack's own proxy. Inspecting the outer connection doesn't make them readable.

**What does full inspection reveal, then?**
Besides the setup token, the forward proxy can read the connect token and the tunnel hostnames.

**Why revoke the setup token after setup?**
Someone who has both the setup token and the connect token can pose as the stack's proxy, and a forward proxy that inspects all connections is able to read both.

**If it can't read MCP traffic, can the forward proxy still reach our MCP servers?**
Under full inspection, yes. Once the tunnel client's image trusts the forward proxy's certificate authority, the proxy can send its own requests to those servers, so every server should require OAuth. Full inspection also needs WebSocket settings on the forward proxy, and it is suitable only where the proxy is trusted with both tokens.

**How do we keep the connect token away from it?**
Exempt the tunnel client from inspection, which takes exemptions for two hostnames. The proxy then sees just the setup component's requests and its setup token.

**Do Tenant Restrictions cover the exempt connections?**
They don't. Those connections have no Tenant Restrictions header.